**Q: With an API key, Claude Desktop picked up our models automatically. Will it do the same after we move to AWS sign-in?**

It won't. When Claude Desktop on 3P connects to Claude Platform on AWS, automatic model discovery happens with two credentials: an API key or a helper script. In those cases the app finds the models your workspace offers. With AWS sign-in or an AWS profile, listing the models is your job, so add at least one under **Models** in the in-app configuration window (**Developer > Configure Third-Party Inference…**). You don't need special identifiers for this. Model IDs match the ones on the Claude API, for example `claude-sonnet-5-5`.